**I fixed a typo in an old user message before resending the history, and the request failed. Why would that matter?**

*The Claude API says `The block is bound to a different conversation`.*

On a Claude model with preserved thinking, you get this error when you send a thinking block back after changing something it followed from: the system prompt, the tools, or a message that sits before the block. Your typo fix edited a message ahead of a thinking block, which falls in that third category.

To get this conversation moving again, drop the invalid thinking blocks from what you send. To keep the error from returning, append updates instead of editing content you already sent, so a correction goes in as new content and the earlier message stays as it was.